`agent-memory-2026-07-22` is a beta header that was added to the `ant` CLI, Anthropic's command-line tool, in version 1.16.0, released on 2026-07-02. The date inside the header's name differs from the date of that release. The next version, 1.17.0, came out on 2026-07-10 and added API support for dreaming.